**Design note: a status dashboard for scheduled agents in Claude Managed Agents**

*Goal.* Show, for each scheduled deployment (a cron schedule that starts agent sessions in the Managed Agents beta), which trigger attempts produced a session and which did not.

*Data source.* Managed Agents writes one `deployment_run` record per trigger attempt, for scheduled and manual triggers alike. Its ID starts with `drun_`. The record contains one of two things: the `session_id` of the created session, or an `error.type`. The dashboard renders a row as a session link in the first case and as a failure in the second.

*Live updates.* A `deployment_run.*` webhook event carries the run's ID as `data.deployment_run_id`. The handler puts that value in the path of GetDeploymentRun and refreshes the row from the response:

```
GET /v1/deployment_runs/{deployment_run_id}
```

*History and failure panel.* Both use ListDeploymentRuns, which shares the top-level `/v1/deployment_runs` path and picks the deployment by query parameter. The failure panel adds a filter:

```
GET /v1/deployment_runs?deployment_id=...
GET /v1/deployment_runs?deployment_id=...&has_error=true
```

Results are paginated, so the loader has to read every page before it shows totals.

*Error labels.* Values of `error.type` include `vault_not_found_error`, `session_rate_limited_error`, `agent_archived_error` and `environment_archived_error`. These four are examples, so the panel shows any other value verbatim.

*Client.* Raw HTTP calls send `anthropic-beta: managed-agents-2026-04-01` alongside `anthropic-version` and the API key. The SDKs add the beta header automatically for `client.beta.deployment_runs.list` and `retrieve` in Python, spelled `client.beta.deploymentRuns.*` in TypeScript.